**Q: We're a Java shop. If we integrate Zoom Virtual Agent on Android, do we have to follow a different bridge setup than the Kotlin people, or is it the same thing?**

It is the same contract, judging by the samples. The Zoom plugin for Claude, a partner-built plugin in Anthropic's knowledge-work-plugins repository, includes a virtual-agent skill with an Android reference map. That map records, as a pattern observed in the samples, that the Java and Kotlin implementations follow the same bridge contract. The bridge is the link between the JavaScript side of the Virtual Agent integration and the native Android code. The map presents this as an observation about the sample code, and it lists Zoom's own Android docs, such as https://developers.zoom.us/docs/virtual-agent/android/get-started/, as the core references.